**Q: On Linux, one of my tools has no internet under srt even though its domain is allowed. Other tools are fine. Why would that happen?**

One known cause is that the tool ignores proxy environment variables. On Linux, Anthropic Sandbox Runtime (srt) currently directs traffic through its proxies using `HTTP_PROXY`, `HTTPS_PROXY` and `ALL_PROXY`. This works for most applications, but programs that don't respect these variables may ignore them, which leaves them unable to connect to the internet.

The srt README lists this as a known limitation and names a future improvement: support for `proxychains` with `LD_PRELOAD` on Linux, which would intercept network calls at a lower level and make bypass more difficult.